No duplicate appears when a setup job runs twice and links the same Claude Tag Bundle to the same Slack channel. The second run receives `200` and the Bundle target that already records the attachment, since a channel or workspace holds a given Bundle at most once. Cleanup jobs behave differently on a rerun: removing the Bundle again produces `404`. These are the repeat rules for attaching and detaching a Bundle in the beta Claude Tag API, which is restricted to Claude Enterprise organizations.